**Q: I'm on a Mac with a recent Claude Desktop, and I reuse one SSH connection through `ControlMaster`. Forwarding still seems active in Desktop's terminal on the remote box. How do I stop it?**

Claude Desktop v4.16336.0 or later normally leaves forwarding off in the terminal and for commands that start with `!`. On macOS or Linux, though, a terminal or `!` command that joins your shared `ssh` connection (`ControlMaster` with `ControlPath`) keeps whatever that connection forwards.

First, remove the settings that turn forwarding on for that connection's host from the SSH config on your computer. Then close the shared connection:

```bash
ssh -O exit <host>
```

This command closes the shared connection and everything that uses it, so finish any work that depends on the connection before you run it.